**`result.result.message.content` in a succeeded batch result**

`result.result.message.content` holds the content blocks of a succeeded Message Batches API result, and each block has a `type`. The first block is not necessarily text, because the message can start with a thinking block. The Claude Cookbook's Python batch example, which sends its requests to `claude-sonnet-5-5` through the SDK's `client.beta` methods, therefore picks the block whose `type` is `"text"` instead of taking the first one.

```python
import anthropic

client = anthropic.Anthropic()
for result in client.beta.messages.batches.results(batch_id):
    if result.result.type == "succeeded":
        # The message can start with a thinking block, so read the text block.
        text = next(b.text for b in result.result.message.content if b.type == "text")
```